**Why something added in Claude on the web shows up in the terminal**

A person who adds a bundle of skills and connectors in Claude on the web can later find it in Claude Code in the terminal, as long as both are signed in to one account. The reason is account-level storage: what gets added on the web or in Claude Desktop belongs to the account rather than to one machine. These bundles are Claude plugins, and the surfaces for adding and using them are web chat, Claude Desktop's Chat tab, and Claude Cowork.